Suppose a Claude Enterprise MCP tunnel on Helm has the egress policy on and reaches several MCP servers through the default rule, which allows all pods in the release's namespace. Listing a single server removes that default rule. To keep the remaining servers covered, name them all when you first fill the list. The value with this first-entry effect is `networkPolicy.egress.mcpServers`.